An administrator rolling out an OAuth MCP server through an MCP tunnel in Claude Enterprise might hope that members get connected automatically. Through a tunnel they don't, and the rollout should include a step in which each member signs in to the MCP server. The feature that is unavailable on this path is auto-connect with Enterprise Managed Auth.